**The permitted-fallback-model rule: scope and checks**

The permitted-fallback-model rule on Claude Platform limits which models may take over a refused request. It binds each entry of a `fallbacks` list and each retry that redeems fallback credit with a credit token. A retry without a token is outside the rule and can use any model. Two details govern the check. Every list entry is measured against the permitted models of the model you requested, never those of the entry before it. A model that you can't access is treated as not permitted.